**Code review question: a teammate replaced my `stop_reason` check with a scan of the content blocks. Overkill?**

*We use `pause_after_compaction` with the beta `compact_20260112` edit in the Claude Messages API, through the Python SDK.*

Your teammate fixed a real gap. A paused response usually has the stop reason `compaction` and contains only the `compaction` block, which holds the summary. When safeguards block the summary, the API still pauses, but the stop reason is `refusal`. The test `response.stop_reason == "compaction"` is false in that case, and the pause goes unnoticed. With `pause_after_compaction` enabled, looking for the block catches both outcomes:

```python
paused = any(block.type == "compaction" for block in response.content)
```

After a refusal the block's content is `None`, so continue from your original messages.